A restaurant-booking agent should call a tool on some turns and simply chat on others. Its developer achieves this by deleting entries from the `tools` list when they aren't wanted, and the Claude API prompt cache is rebuilt from scratch each time, because a tool-definition change invalidates all three tiers: tools, system and messages.

Leave the list alone and set `tool_choice`, the request parameter that steers tool use, per request instead. A `tool_choice` change keeps both the tools cache and the system cache. The same holds for changes to images and to message content, so a diner sending a photo of a menu doesn't disturb those tiers either.

The move isn't free: the messages cache is lost, so the conversation history is no longer read from cache on that request.